Chen has a few minutes before a release review and wants a fast sanity check on the guidance in the Zoom plugin for Claude, without reading every file.

The preflight runbook of the plugin's `general` skill lists three "Quick Probes" that suit this:

- The routing matrix, which directs requests to skills, still points to existing `SKILL.md` files. `SKILL.md` is a skill's entrypoint.
- Use-cases include at least one concrete implementation chain.
- The OAuth and scopes guidance matches the current Zoom Marketplace app model.

She opens the routing matrix and confirms that each target file exists. Next she scans the use-cases for any that lack a concrete implementation chain. Last, she compares the OAuth and scopes text with the current Marketplace app model; the runbook lists https://marketplace.zoom.us/ among its official docs.